After moving a weekly usage digest for a veterinary clinic chain onto a new HTTP library, the developer sees nothing but `Not found`. The library's helper had put the secret in a different header.

The Claude Compliance API expects the key in `x-api-key`. A bare 404 `Not found` (type `not_found_error`) is its answer when the key is missing or of the wrong type. The request should look like this:

```text
GET /v1/compliance/activities
x-api-key: sk-ant-api01-...
```

Check the prefix too. It must be `sk-ant-api01-` (a Compliance Access Key) or `sk-ant-admin01-` (a Console Admin API key).

Suppose the header is fixed and every call works except one. The credential is then not the suspect, because a nonexistent path returns the same body. Compare that one path with the Compliance API reference. The Security posture and transparency log endpoints have their own causes for a bare `Not found`.